The data that Claude reads from BigQuery or another Google service in Claude Desktop on third-party inference ends up in the conversation, so it goes to the inference provider that the organization uses. It does not travel through Anthropic's infrastructure, and the Google tokens that authorize the access stay on the user's device. This follows from how the connection to Google's remote MCP servers works: the device talks to Google itself.